**New self-hosted Managed Agents server rejects my MCP agent, repo session, and env var credential**

*Three separate things fail on our freshly installed server, all of which work on hosted Claude Managed Agents. Are these unsupported?*

All three are supported on a self-hosted Claude Managed Agents server, but each is off after installation and waits on its own server setting.

| Feature | What is blocked until setup |
| --- | --- |
| MCP servers | Saving an agent that names an MCP server |
| Git repositories | Creating a session with a `github_repository` resource |
| Environment variable credentials | Creating an `environment_variable` credential |

Configure the matching setting on the server for each feature that you use, then try the operation again. Doing this before you create the application's agents avoids these failures.